Whether an AI agent acts as itself or as an extension of one person is one key way to tell two kinds of agents apart. An agent that uses its user's credentials and knowledge is single-player. An agent that operates under an identity of its own is, in the vocabulary of Claude Academy's course Building Effective Human-Agent Teams, a multiplayer agent.